If a Python Agent SDK app running Claude Opus 4.7 or a later model receives no thinking content in its `ThinkingBlock` outputs, the API default explains it: for those models, thinking text is `"omitted"` unless the app asks otherwise. Requesting `"summarized"` brings the content back. That value goes in the `display` key of the `ThinkingConfig` dictionary passed as the `thinking` option of `ClaudeAgentOptions`.

```python
thinking = {"type": "adaptive", "display": "summarized"}
options = ClaudeAgentOptions(thinking=thinking)
```